**What changes at November 8, 2026 for plugin pins?**

*I inherited a Claude Enterprise plugin whose version was chosen over the API. A teammate said the date of that call matters.*

It does. If the pin (the chosen served version of an organization-owned plugin) was set through the Plugins API before November 8, 2026, treat it as though it had been set in claude.ai. Under a claude.ai pin, a version an administrator saves in claude.ai might become served without anyone choosing it, when the newest version before the save was the served one or one waiting for its content scan.

To replace the older pin, use the Plugins API to set the version you want served: send `POST /v1/organizations/plugins/{plugin_id}` with that version as `served_version_id`. It can be the version already served.